The platform lead at a media company has a complaint: each outside service that his team hooked up to Claude was wrapped in a different home-made way, so no two integrations look alike. He wants one consistent kind of component standing between the application and each service.

An MCP Server, part of Model Context Protocol (MCP), is that component. It acts as a specialized interface to an outside service and provides access to data or functionality that the service implements. It exposes three kinds of things, namely tools, prompts and resources, and it exposes them in a standardized way. The service still supplies the underlying data and functionality, while the MCP Server is the interface in front of it. His team's application connects to an MCP Server for each service in place of the custom wrappers.